**Q: Setting up Datadog for Claude Tag, the form has a checkbox about including a plugin. Do I need it, or can I untick it?**

Keep it ticked. The Datadog connector gives Claude access to Datadog's HTTP API, and the Datadog plugin from Anthropic's plugin marketplace is what tells Claude how to call that API, so the two belong together. When the connect form offers to include the plugin, leaving the box selected takes care of it. If the form doesn't make that offer, add the Datadog plugin yourself on the **Skills and plugins** tab of the Claude Tag admin settings.